# Long-running and unattended work in Claude Code

When Claude Code works without a person watching each step, work can be interrupted, can stop at a limit, or can go on longer than intended. Versions 2.1.243 and 2.1.246 addressed each of these cases.

Interruption is the concern in non-interactive sessions, meaning `-p` runs, SDK sessions and cloud sessions. A server error, a connection loss or a stall can cut a response off mid-stream. Such a session used to end with an error; from 2.1.246 it continues the response automatically.

Limits matter for subagents, the agents to which a session hands work. A subagent that reached its `maxTurns` limit previously appeared finished. In 2.1.246 its output comes back marked as partial, together with a hint that `SendMessage` can continue it.

The same release bounded the check-ins that `/goal` makes on long-running background work. An idle session starts no more than three of them per goal. Once the user sends another message, three more are allowed.

For `/loop` tasks, the earlier 2.1.243 release supplied visibility. It added a Loops breakdown to `/usage` that reports each loop's run count, total tokens, tokens per run and last run, which makes a runaway or chatty loop easy to spot. It also reduced terminal output: consecutive wake-ups in which Claude has nothing to do fold into one line, where each was previously printed separately.